**Code review: a Docker Compose rollback script for self-hosted Claude Managed Agents**

The submitted Bash script redeploys the release that ran before an upgrade. `$NEW_DIR` and `$OLD_DIR` are the two Compose directories.

```bash
cd "$NEW_DIR"
docker compose down
cd "$OLD_DIR"
docker compose up --build -d
```

**1. Clear the credentials in the shell.** Compose passes `ANTHROPIC_BASE_URL`, `ANTHROPIC_API_KEY` and `ANTHROPIC_AUTH_TOKEN` to the server, and the server uses them for model calls. Unset all three.

**2. Identify the whole stack.** With extra Compose files, `COMPOSE_FILE` must name every file, including `docker-compose.yml` and any `docker-compose.override.yml`. Export a custom project name as `COMPOSE_PROJECT_NAME`.

**3. Protect the idle cleanup setting.** Both `.env` files should already set `CMA_SANDBOX_WORKSPACE_KEEP=0`, which stops deletion of idle sessions' `/workspace` files. A value in the terminal overrides that `0`, so unset it.

**4. Add a wait.** Idle sandboxes have to save their memory store files before shutdown. Wait for `CMA_SANDBOX_MAX_IDLE` from the new `.env` plus 1 minute, which totals 2 minutes by default.

**5. Stop sandboxes first.** `docker compose stop sandbox` comes before `docker compose down`.

**6. Handle failure.** The `up` command waits until the server is ready. If it fails, read the logs. When they contain `cannot downgrade`, stop the redeploy and restore a database backup.

Revised for a stack with an egress file and default timings:

```bash
unset ANTHROPIC_BASE_URL ANTHROPIC_API_KEY ANTHROPIC_AUTH_TOKEN
export COMPOSE_FILE=docker-compose.yml:docker-compose.egress.yml
unset CMA_SANDBOX_WORKSPACE_KEEP
sleep 120
cd "$NEW_DIR"
docker compose stop sandbox
docker compose down
cd "$OLD_DIR"
docker compose up --build -d || docker compose logs
```